A lab manager notices that each person in the group decides on the spot what to paste into an AI tool and what to ask it to do, and no two people decide alike. He wants to settle his own approach first. The opening section of the Claude Academy course AI Fluency for Scientists (beta), titled "Lay the groundwork," is about this step. Its advice is to make a plan before giving an AI any work: how you will collaborate with it, and what data you feel comfortable sharing with it. After finishing that part, he understands different approaches for collaborating with AI and has rules for what he wants to share.